"Models ignore dead text" would neatly explain why trimming a prompt sometimes saves no money, but one measured experiment on a Claude app needed a stronger explanation. There, a demand for forced reasoning was indeed disregarded entirely, while an instruction to write plan files was really followed in 17 runs out of 20. Taking out both produced no saving, so followed instructions can also be irrelevant to the bill. The check that revealed which instructions were live is called an engagement census.